**Position optional, or position not accepted?**

Mouse actions in Claude API computer use handle location in different ways. Some may carry a target and otherwise act where the pointer already is: these are `scroll` and the clicks `left_click`, `right_click`, `middle_click`, `double_click` and `triple_click`, for which `coordinate` is optional. Others can't carry a target at all. `left_mouse_down` and `left_mouse_up` always arrive with this input:

```json
{}
```

They press or release the left button at the cursor, so the pointer gets there first through `mouse_move`, the `computer_toolset_20260801` member that goes to `coordinate: [x, y]` with no click.